The `build-zoom-rest-api-app` skill, the REST API reference in the partner-built Zoom plugin for Claude (found in Anthropic's knowledge-work-plugins repository), matches two of Zoom's OAuth authorization flows to two kinds of app. It assigns Server-to-Server OAuth, often shortened to S2S, to backend automation. It assigns User OAuth with PKCE to user-facing apps. The pairing appears in the authentication step of the skill's Quick Start Path, which points to `concepts/authentication-flows.md` and cross-references `zoom-oauth`.